A support lead looks after a dozen customer-built connectors for Claude.ai and has time to contact only the owners who are at risk from a recent sign-in change. He needs a single test that sorts them.

The draft deprecation announcement in the anthropics/claude-ai-mcp repository names the affected group. Claude.ai's removal of the path-aware discovery fallback, effective January 8, 2026, affects MCP (Model Context Protocol) servers that relied on path-aware authorization server metadata discovery instead of implementing Protected Resource Metadata (PRM). The pattern to look for is:

```
/.well-known/oauth-authorization-server/{path}
```

He can ask each owner two questions: does the server implement PRM, and did its OAuth sign-in depend on metadata being found at a URL of that form? Owners with no PRM and that dependence are the ones to contact. Root-based discovery and the default endpoints `/authorize`, `/token` and `/register` did not change.